To have N-1 of N same-prefix requests read from the Claude prompt cache, one request has to go ahead of the rest. Its first streamed token is the signal that the shared prefix is cached and readable, and the application can release the others at that point without waiting for the response to complete. This send-one-then-release sequence is the cache-friendly way to run a fan-out on the Claude API.